**`stream: true` on a pre-warm request**

`stream: true` is not permitted on a prompt cache pre-warm request in the Claude Messages API. A pre-warm request sets `max_tokens: 0` so that the API reads the prompt, writes the cache at any `cache_control` breakpoint, and returns without generating anything. Streaming implies output, and a budget of zero tokens cannot produce any, so the combination is rejected with an `invalid_request_error`. Sent without streaming, the request returns an empty `content` array, `stop_reason: "max_tokens"` and a fully populated `usage` block.